Priya maintains an internal dashboard for a logistics company. Her team runs agents in long sessions, and when a colleague reports that one strand of work looks stuck, she wants to look up just that strand. She already has the session's ID and the strand's ID from a log line.

The fit is Get Session Thread, a beta endpoint of the Claude API for Managed Agents. A thread is an execution thread within a session, and this endpoint retrieves a single one:

```
GET /v1/sessions/{session_id}/threads/{thread_id}
```

Priya substitutes her two IDs into the path and sends a GET request. Because the endpoint is in beta, her request carries the header `anthropic-beta: managed-agents-2026-04-01`. The answer is one `BetaManagedAgentsSessionThread` object, which her dashboard can display next to the colleague's report.